**I thought an empty `managed-mcp.json` overrides everything. Why does our company search server still load in Claude Code?**

An empty server map, `{"mcpServers": {}}`, doesn't cancel what administrators have separately provided or permitted. Servers listed under `managedMcpServers`, the managed setting that hands remote MCP servers to every user, keep loading even when `managed-mcp.json` defines nothing. If your search server is listed there, that explains it.

The same goes for anything else you allow alongside the managed set, for example claude.ai connectors enabled with `allowAllClaudeAiMcps` or the built-in Claude in Chrome server enabled with `allowClaudeInChromeWithManagedMcp`. When your goal is to disable MCP entirely, leave those keys unset.